`count(text)` is a small helper that wraps the Anthropic Python SDK's `client.messages.count_tokens` method. It takes any string, sends it as one user message, and returns the response's `input_tokens` as an integer. The model ID inside it should be the one used for inference, because Claude token counts are model-specific; this version counts against `claude-opus-5-6`.

```python
from anthropic import Anthropic

client = Anthropic()
def count(text: str) -> int:
    return client.messages.count_tokens(
        model="claude-opus-5-6",
        messages=[{"role": "user", "content": text}],
    ).input_tokens
```